# Reading a capture: raw events around a Resumable Messages pause

This annotated capture shows streamed traffic with Resumable Messages enabled, a beta feature of the Claude API that lets a turn pause and continue in another request.

**End of the first response**

```sse
event: content_block_delta
data: {"type": "content_block_delta", "index": 1, "replayed": false, "delta": {"type": "text_delta", "text": "An ind"}}

event: content_block_stop
data: {"type": "content_block_stop", "index": 1, "incomplete": true}
```

The delta is new output, since `replayed` is `false`. The stop event has `incomplete` set to `true`, so block 1 stays out of `content`.

Two events remain in this stream. `message_delta` reports `stop_reason` (here `max_tokens`) and holds the token at `delta.stop_details.resumption.token`; `message_stop` comes after it. The stop reason alone doesn't promise a token: `max_tokens`, `server_timeout` and `pause_turn` can arrive with another resumption type, such as `unavailable`, and `model_context_window_exceeded` is likewise treated as having no token.

**Start of the resuming response**

```sse
event: content_block_start
data: {"type": "content_block_start", "index": 0, "content_block": {"type": "text", "text": ""}}

event: content_block_delta
data: {"type": "content_block_delta", "index": 0, "replayed": true, "delta": {"type": "text_delta", "text": "An ind"}}

event: content_block_delta
data: {"type": "content_block_delta", "index": 0, "replayed": false, "delta": {"type": "text_delta", "text": "ex speeds up"}}
```

The block restarts empty and is sent again from its beginning. "An ind" is flagged `replayed` because the paused response already returned it, and "ex speeds up" is new.

The index has changed from 1 to 0, because numbering restarts with each response. Blocks are therefore assembled per response using every delta, replayed ones included, which yields "An index speeds up". Only the display drops a replayed delta, and only if that text was already shown.